A lab manager in a biology department knows exactly how sample inventories should be reported, but he has never written software. He wants help turning that knowledge into something an AI agent can follow, and he wants to know what separates a good result from a weak one.

The format is an Agent Skill, a folder of instructions, scripts and resources built around a SKILL.md file. Anthropic offers two aids. The skill-creator skill, found in Anthropic's public skills repository, can guide him through the creation steps: identifying a repeated task, writing SKILL.md, adding scripts and reference files, installing, and testing. Anthropic says that non-engineers such as analysts and domain experts can create and test a first skill in under 30 minutes with skill-creator, which guides them interactively.

For his second question, Anthropic's "Skill authoring best practices" guide covers what makes a skill work well.